Mei's company hosts staff meetings, public webinars and its own video sessions built on Zoom technology. She would like one piece of code that connects to the live media whichever kind has just started.

The `@zoom/rtms` SDK, the second option in the Realtime Media Streams (RTMS) quickstart of the Zoom plugin for Claude, handles this. The app listens with `rtms.onWebhookEvent`, ignores everything except the three start events, creates a client and joins with the payload:

```javascript
import rtms from "@zoom/rtms";

const RTMS_EVENTS = ["meeting.rtms_started", "webinar.rtms_started", "session.rtms_started"];

rtms.onWebhookEvent(({ event, payload }) => {
  if (!RTMS_EVENTS.includes(event)) return;

  const client = new rtms.Client();
  client.join(payload);
});
```

Mei needs no branch for the different identifiers, because the SDK accepts both `meeting_uuid` and `session_id` transparently. The quickstart's full example registers its media callbacks on the client before it calls `client.join(payload)`.